**Reference card: status codes from the Compliance API local session endpoints**

These codes apply to the three endpoints that serve sessions run on users' machines in Claude Enterprise organizations: the list (`GET /v1/compliance/apps/sessions/local`), the single-session retrieve, and the `/messages` transcript endpoint.

**400 Bad Request.** The list returns it when the upper `created_at` bound is not after the lower one. Equal values pass only for the pair `created_at.gte` and `created_at.lte`. All four filters, including `created_at.gt` and `created_at.lt`, take an RFC 3339 timestamp whose UTC offset is required, as in `2026-07-01T00:00:00Z`.

**403 Forbidden.** An Admin API key (`sk-ant-admin01-...`) gets this response. Use a Compliance Access Key.

**404 with `Local sessions are not available.`** Any of the three endpoints sends this message when local sessions are not available to your parent organization. Separately, the retrieve and messages endpoints return 404 for sessions under zero data retention, and such sessions are excluded from the list.

**429 Too Many Requests.** Local calls draw on the shared Compliance API rate limit and nothing else. The second request budget belongs to the remote session endpoints and does not apply here.

**503 on any endpoint.** Session listings or captured content are temporarily unavailable.

**503 on messages only.** With customer-managed encryption keys, transcripts are encrypted under your key and are normally returned as usual. While the key is disabled, revoked, or unreachable, the affected transcript pages return 503 Service Unavailable. Those messages are never labeled `not_captured`. List and metadata calls are unaffected, so if they succeed while transcript pages fail, check the key.

**A successful list that lacks a new session.** New sessions and messages surface after a short processing delay, typically minutes. An absence just after a session starts is not proof that it went uncaptured.